An empty list from the Activity Feed on Claude Platform on AWS is not a sign that the Compliance API is off. Getting a list of any length proves that it is on. Emptiness can also reflect timing, because an Access Transparency event, the record of a data view by Anthropic personnel, may need up to 2 business days to show up. The call that returns this list is `GET /v1/compliance/activities`.